Before a design review, a solutions architect at a furniture chain has to draw how messages travel between the company's app, a hosted shopping assistant and the inventory systems.

For the shopping agent in Anthropic's commerce-agents repository, running on Managed Agents (beta), there are two links to draw. The first joins the app and the hosted agent: the app sends `user.message` events and gets back `agent.message` events (assistant text) and `agent.custom_tool_use` events (presentation tool calls the app executes). The second joins the hosted agent and the company's own infrastructure: the agent calls the storefront-mcp-server using MCP over HTTPS, with a credential taken from a vault. That server sits over a `StorefrontBackend`, which is where the commerce data lives. In the architect's drawing, the server and backend belong on the company's side and the agent on Anthropic's.